Pointing a federated token at a different service account cannot be done from the client side in Claude Platform's Workload Identity Federation. The federation rule has a target service account, and the minted token acts as that account. A developer may therefore leave the account out of the exchange altogether. One who does state it has to give the `svac_...` ID of the rule's own target. This holds for the `service_account_id` field of the `POST /v1/oauth/token` request and for the SDK variable `ANTHROPIC_SERVICE_ACCOUNT_ID`.